**Empty thinking text from Claude Sonnet 5.5**

If a Claude API response from Claude Sonnet 5.5 contains thinking blocks but printing them shows nothing, the request is using the default display mode, `"omitted"`. The blocks are returned with empty thinking text. Anyone who wants to read how the model reasoned, for example about which tool to call, has to ask for a summary of the reasoning. That is done by adding `"display": "summarized"` to the `thinking` parameter, as in this Python SDK argument:

```python
thinking={"type": "adaptive", "display": "summarized"}
```